A small design agency keeps its Claude plugin catalog on a file-sharing host where any customer can publish. Ingrid, who manages the agency's laptops, noticed that the plugins install automatically although she never fixed a version, and she assumed that this meant the host was trusted.

Claude Desktop on 3P keeps a list of public hosts. A pin, which sets the exact marketplace version that devices get, is optional for a git repository or `url` marketplace on any host outside that list. It is also optional for a private git repository with a `"userGit"` or `"credentialHelper"` credential. A public host missing from the list is treated as the organization's own server.

Ingrid should therefore pin any entry on a host where people outside her organization can publish: `manifestSha256` for her `url` marketplace, or a full commit SHA in `ref` for git.